An improv troupe's scene-starter app keeps proposing the obvious: two strangers, an elevator, an awkward silence. As a workaround, its developer wrote a script that replaces random nouns with thesaurus picks after the language model responds, and the results often read as nonsense.

Temperature addresses this during generation itself. It is the parameter that controls the randomness of a model's predictions. A higher temperature leads to more creative and diverse outputs, with multiple variations in phrasing and, for fiction such as scene premises, variation in the answers as well. Adjusting it lets a user encourage the model to explore rare, uncommon, or surprising word choices and sequences, where it would otherwise select only the most likely predictions. The developer can raise the temperature for scene ideas. For the app's plain show-time notices, a lower value fits better, since it keeps to the most probable phrasing.